**I left `diagnostics` off my first call and added it to the second with the first response's ID. Why was there nothing to compare against?**

The `diagnostics` object is the opt-in. The Claude API stores a cache diagnostics fingerprint only for requests that include it, so your first call left nothing to look up and the second gets `previous_message_not_found`. Include the object from turn one:

```json
"diagnostics": { "previous_message_id": null }
```

The stored fingerprint consists only of cryptographic hashes and token-count estimates, never raw prompt content. It is keyed by the response `id`, which is why you pass that `id` as `previous_message_id` next time. It is scoped to your organization and workspace, expires after a short period, and is not used for any other purpose.